# Questions and answers: running Claude Code from your home directory

**Does accepting the workspace trust dialog in my home directory stick?**
No. When you accept it in the home directory itself, Claude Code doesn't save the trust.

**Then why do the allow rules in `~/.claude/settings.local.json` work at once?**
Your home directory is a configuration home, and there Claude Code applies the folder's `.claude/settings.local.json` right away, with no git check and no wait for trust. A directory also qualifies if you have set its `.claude` subdirectory as `CLAUDE_CONFIG_DIR`. One case loses the shortcut: if that directory sits inside a git repository and Claude Code keeps your local settings at the repository root instead, the rules are held like anywhere else.

**What happens to local settings in other folders?**
Claude Code holds their rules like project settings until it has run git to confirm the file is yours. It runs git only after the folder is trusted, either because you accepted the dialog for it or for a parent whose trust extends to it, or because the session is a `-p` or SDK one, which counts as accepted. Following that check, the rules of an untracked file or of a file outside any git repository apply, even without trust for that exact folder.

**Will rules in `~/.claude/settings.local.json` cover all my projects?**
They won't. The exception skips only the trust step, and the file remains local scope, read solely in sessions you start in the home directory. Rules meant for every project go in user settings: `~/.claude/settings.json`, or `$CLAUDE_CONFIG_DIR/settings.json` if you set `CLAUDE_CONFIG_DIR`.